Trivia questions for a pub-quiz app are generated on App Engine, fact-checked on GKE with Workload Identity, and reformatted nightly on Compute Engine. The lead developer assumes Anthropic must be told separately about each place that signs tokens, and starts drafting three registrations.

Only one is needed. In Workload Identity Federation (WIF), which swaps Google identity tokens for Claude API access tokens, Google is registered once as a federation issuer:

```json
{
  "name": "gcp",
  "issuer_url": "https://accounts.google.com",
  "jwks": { "type": "discovery" }
}
```

That issuer covers Cloud Run, Compute Engine (GCE), Cloud Functions, App Engine and GKE with Workload Identity. The `jwks` type is `discovery` because Google publishes its OpenID Connect (OIDC) discovery document publicly. To distinguish the quiz app's three workloads, the developer uses federation rules, which match on token claims, and leaves the issuer count at one.